**`managedMcpServers` as a temporary block on user and repository servers (Claude Desktop on 3P)**

`managedMcpServers`, a managed-configuration key of Claude Desktop on 3P (third-party deployments), has a side effect when it contains a server: Claude Code connects no MCP server from users' or repositories' Claude Code files. This lasts until January 6, 2027, at the earliest. Before then, administrators should update all devices to a version that has `strictPluginOnlyCustomization` (19.56994.0 or later), which performs the same block, and then set it:

```json
{"strictPluginOnlyCustomization": ["mcp"]}
```